**Chatting without contributing to training while Model Improvement stays on**

A Claude Free, Pro or Max user may have allowed Anthropic to train on their chats, through the Model Improvement option in Privacy Settings, and still want a particular conversation left out. There is no need to switch the setting off for that conversation. An Incognito chat serves the purpose, since Anthropic excludes Incognito chats from use in improving Claude whether or not Model Improvement is enabled.